During a planning meeting, a health plan's medical director asks who answers for the outcome when software suggests approving a service and a reviewer disagrees.

The disclaimers of the Prior Authorization Review Skill, in Anthropic's Claude for Healthcare plugin, address this directly. The skill generates draft recommendations only, and "The payer organization remains fully responsible for all final authorization decisions." Every AI-generated recommendation requires review and confirmation by appropriate professionals before it becomes a final decision. A reviewer who disagrees is not bound by the draft: users may accept, reject, or override any recommendation, with documented justification. For the medical director, this means that the plan keeps responsibility for each prior authorization decision, and a reviewer who departs from the draft records the reason for doing so.